**`max_turns` and plan mode after leaving the Claude Agent SDK**

`max_turns` (TypeScript: `maxTurns`) and plan mode are Claude Agent SDK features that the SDK handled automatically in a process you operated. On Claude Managed Agents (beta), Anthropic runs the agent loop, and the tradeoff is that both become your client's responsibility. For `max_turns`, the client counts turns itself. For plan mode, the client uses two sessions: a planning-only session comes first, and a second session then runs the plan.